A programming tutor app lets Claude run shell commands on practice exercises. Its handler reads `block.input["command"]` directly and crashes whenever a tool call arrives without that key.

Anthropic's orchestration mode example for the Claude API validates input to the `bash_20250124` tool before running anything. Its Python dispatcher takes a tool use block and returns an `(output, is_error)` pair:

```python
def handle_bash_block(block) -> tuple[str, bool]:
    if block.input.get("restart") is True:
        return "Shell restarted.", False
    command = block.input.get("command")
    if not isinstance(command, str) or not command:
        return "bash error: no command was provided.", True
    return run_bash(command)
```

The `restart` check comes first, so a restart request is acknowledged without needing a command. A `command` that is missing, empty or not a string yields an error result. Anything else goes to `run_bash`, the example's function that executes the command locally in a fresh subshell. A production agent should use a long-lived shell.